**`client.beta.skills.delete(skill_id)` in the Anthropic Ruby SDK**

`client.beta.skills.delete(skill_id)` removes a Skill through the beta Skills resource of the Anthropic Ruby SDK. Version 1.67.0 (2026-08-27) changed it in two ways. The call began deleting the Skill together with all of its versions, where earlier releases refused the deletion while any version existed. Its return type also moved from `Anthropic::Models::Beta::SkillDeleteResponse` to `Anthropic::Beta::BetaDeletedSkill`.

```ruby
deleted = client.beta.skills.delete(skill_id)
# => Anthropic::Beta::BetaDeletedSkill
```